**Q: I want friendly error messages in my Compliance API client: "bad ID format", "no such org", "not yours". Does the effective settings endpoint give me enough to tell those apart?**

It doesn't. The effective organization settings endpoint answers four different situations with one identical 404 Not Found:

- The organization is unknown.
- The ID is not a valid UUID.
- The organization sits outside your parent's tree.
- Your parent organization lacks access to this endpoint.

As a result, a 404 never reveals whether an organization exists, and "no such org" would be a guess. Word your message as "settings could not be retrieved". You can validate the UUID format on your side and compare the ID with the List organizations output. When all requests return 404, contact your Anthropic representative.